**invoice-chase: the same invoice in Stripe and QuickBooks**

The invoice-chase skill in Anthropic's small-business plugin addresses a case that arises when Stripe is enabled. A customer who appears both in QuickBooks accounts receivable (AR) and among Stripe's overdue invoices may owe just one invoice that is recorded in two systems. The skill tells Claude to match on invoice number first and, if no number matches, on amount plus due date. When the result is uncertain, Claude is to flag it to the owner and send only one reminder rather than two.